**Delete Invite with curl**

Delete Invite, a beta organization endpoint of the Claude API, deletes a pending invite. In this curl call, `$INVITE_ID` holds the invite's ID and `$ANTHROPIC_API_KEY` holds the key sent in an `Authorization: Bearer` header:

```bash
curl https://api.anthropic.com/v1/organizations/invites/$INVITE_ID \
    -X DELETE \
    -H 'anthropic-version: 2026-10-21' \
    -H "Authorization: Bearer $ANTHROPIC_API_KEY"
```

The `-X DELETE` flag sets the HTTP method, and the `anthropic-version` header is optional.